**When the content of what Claude Code sends is the problem**

Sometimes a turn in Claude Code fails because of what the request contains, for example a conversation and attachments that no longer fit in the model's context window. Such a failure can arise in two places. Usually the API received the request and rejected it, and Claude Code shows what came back. In a smaller number of cases, Claude Code raises the error on its own side and nothing is sent at all. Both kinds fall under one category, called request errors.